**Epiq Discover in the Claude Marketplace**

Epiq Discover is a listing in the Claude marketplace, found at claude.com/marketplace/plugins/epiq-discover. It supplies tools for the Epiq Discover eDiscovery (electronic discovery) platform, and the listing offers an "Add to Claude" option so that Claude can use those tools.

Access follows the person who is signed in. Each call executes as the authenticated user, and the results that come back are scoped to that user's permissions. Two people with different permissions on the platform therefore get results bounded by their own access.

The capabilities fall into two broad areas. The first concerns projects and the data they hold. The tools can list projects, create them and give an overview of one. They can browse, manage and delete Data Hub files. Search is available in two forms, ad-hoc searches and saved searches. The same area includes reports, Early Data Assessment, and the analysis and flagging of email domains.

The second area concerns the documents themselves. A document can be retrieved as metadata, as text or as markup, and its history can be retrieved as well. The tools handle tagging and coding of documents, along with management of the coding forms used for that work. Documents can be promoted to review, and they can be summarized. The tools also cover Bates-numbered productions, meaning sets of produced documents that carry Bates numbers as identifiers.

Across both areas the permission rule is the same: whether Claude is listing projects, running a saved search or retrieving a document's text, the Epiq Discover call runs under the authenticated user's identity.